**Checkpointing in Claude Code**

Checkpointing is the Claude Code feature that automatically tracks the file edits Claude makes while you work. Each checkpoint is a restore point for the files Claude edits. You reach those restore points through the rewind menu, which opens when you run either of these commands inside your session:

```text
/rewind
/undo
```

The second command is an alias of the first, so both lead to the same menu.